In Anthropic's claude-for-legal repository, the saas-msa-review skill begins its liability cap procedure by separating direct damages from indirect or consequential damages. It tells Claude to determine whether the cap in a SaaS agreement applies to all liability or only to direct damages, and to state explicitly how both categories are treated. The skill's reasoning is that a 12-month cap on direct damages, with consequential damages left uncapped, is a completely different position from a 12-month aggregate cap.